**`CLAUDE_STREAM_IDLE_TIMEOUT_MS` values for an Anthropic API upstream**

`CLAUDE_STREAM_IDLE_TIMEOUT_MS` covers these thinking pauses when `provider: anthropic` is a model's only upstream on a Claude apps gateway: about 20 minutes at the default `300000`, 30 at `900000`, and 45 at `1800000`. Confirm the cause first by reproducing the failure with `claude --debug-file ./claude-debug.txt` and searching that file for this line:

```text
Error streaming, falling back to non-streaming mode: Stream idle timeout - no chunks received
```

Then pick the value whose time covers your longest pause and deliver it to Claude Code in a gateway policy.